**Old Secret deletion: which clusters and which name**

Deleting the old Secret follows the revocation of an MCP tunnel connect token in Claude Enterprise. It applies to each cluster where a new Secret was created to hold the new token. The Secret to remove is the one whose name you recorded from `tunnel.connectTokenSecret` in your Helm values before setting the new name there. An install where a secrets tool writes the token keeps its existing Secret and restarts its pods, so it has no new Secret replacing an old one.